The `fallbacks` parameter conflicts with fallback credit on the Claude Messages API. Fallback credit is a beta feature for retries that you write yourself: after a refusal, you resend the request to another model with `fallback_credit_token` to lower the cost. A retry that carries that token can't set `fallbacks` as well, so leave the parameter out of that request.